"Am I truly learning this, or am I just along for the ride?" A student studying with Claude or another AI assistant is expected to answer that question honestly, according to the AI Fluency for Students course on Claude Academy. The course's 4Ds framework has a name for this self-evaluation during learning: it is Discernment, one of four competencies alongside Delegation, Description and Diligence.